**Session found, history not found, during a Claude Code teleport**

During a teleport, which pulls a cloud session into the terminal, Claude Code can find the session and still get a not-found result for its conversation history. It then gives you a link for viewing the session in a browser. A report is warranted when the browser shows the session and a repeated teleport hits the identical failure. The message has this form:

```text
Couldn't load the history of cloud session <session-id>. Check it at https://claude.ai/code/<session-id>?from=cli
```